A graduate student has written a small fix for the Anthropic SDK for Rust and is about to start a year of fieldwork with little internet access. She worries that handing over her patch will commit her to answering users' questions about it afterward.

It will not. Section 6 (Support and Warranties) of the project's Individual Contributor License Agreement v2.2, the file `CLA.md` in the GitHub repository anthropics/anthropic-sdk-rust, says that contributors are not expected to provide support for their Contributions, except to the extent they desire to. A Contribution is original work of authorship that is intentionally submitted to Anthropic, PBC for inclusion in, or documentation of, its products.

The agreement names three options: "You may provide support for free, for a fee, or not at all." She can help when she has time, charge for her help, or offer none.